Repeated large prompt cache writes on the Claude API sometimes come with no explanation from a payload diff or from cache diagnostics. If the requests have thinking enabled, check which model is serving them. On a model that removes earlier turns' thinking blocks, the invalidation happens on the server, not in the payload the client sent. That cause, prior-turn thinking-block stripping, should be excluded before searching request bodies for a difference.